No matter which setting she changes, the developer of a pet-adoption matching service gets the same two words back when her worker swaps its identity token for Claude API access. She has started dumping the whole response body in search of a hint.

The body holds none. In Workload Identity Federation (WIF), a denied exchange at `POST /v1/oauth/token` returns a `401` `authentication_error` whose message is always `Authentication failed`. The response is opaque on purpose, since a more specific error would let a caller probe rule configuration.

The deny reason is recorded on the authentication history page in the Claude Console, at https://platform.claude.com/keys/workload-identity?tab=history. For recent attempts it shows the issuer and federation rule that Anthropic evaluated, the JWT claims it inspected, and the validation step that failed. Starting there usually makes manual inspection of the token unnecessary.